**Ten rounds in, my train failures are mostly one-offs scattered across unrelated topics, and the analyzer ignores them. Is it broken?**

Probably not. When you hill-climb a Claude-powered app (run a fixed eval, read the failures, change something, run again), the per-round analyzer looks for the "single behavior that most often costs the grade." That instruction sends it to the worst failure bucket first, every round. A bucket that costs only one or two cases doesn't reach the top of that ranking, so a long tail of many small buckets goes untouched however long the serial loop runs. You see the tail by spending a round categorizing all remaining train-split failures by root cause. If many small dimensions turn out to have no coverage, handle them together in a breadth pass.